`#[Constrained(itemClass: MyModel::class)]` declares the element type of an `array` property for structured outputs in the Claude PHP SDK, and a `/** @var MyModel[] */` docblock does the same. The SDK adds an `items` schema (the description of each element) only when that element type is a nested `StructuredOutputModel`. Scalar arrays such as `string[]` and `int[]` emit an unconstrained `{"type":"array"}`.

```php
use Anthropic\Lib\Attributes\Constrained;
use Anthropic\Lib\Concerns\StructuredOutputModelTrait;
use Anthropic\Lib\Contracts\StructuredOutputModel;

class Address implements StructuredOutputModel { use StructuredOutputModelTrait; public string $street; }

class Profile implements StructuredOutputModel
{
    use StructuredOutputModelTrait;

    #[Constrained(itemClass: Address::class)]
    public array $addresses;
}
```